**Choosing between `WithQuery` and `WithJSONSet`**

*Code review question. A colleague and I disagree about whether the Anthropic Go SDK has one catch-all option for parameters the Claude API doesn't document. I say there is one and it figures out the placement. Who's right?*

Your colleague. The SDK has two request options, and the choice follows from where the parameter has to travel. `option.WithQuery()` adds it to the query string of the URL. `option.WithJSONSet()` writes it into the JSON request body, at a location given as an sjson path:

```go
option.WithJSONSet("some.json.path", map[string]string{"my": "object"})
```

Both functions live in the SDK's `option` package, whose request options can be supplied to the client or to an individual request. Find out first whether the parameter belongs in the URL or the body, then use the matching option.